Aiko, a freelance web developer, had a habit of writing several paragraphs to describe each custom helper she set up in Claude Code, and she never deleted the ones from finished client projects. Eventually she saw `Agent descriptions are over the 15.0k-token limit` and wanted it gone.

The helpers are subagents, defined in agent files such as those in `.claude/agents/`. The warning fires when their names and `description` frontmatter fields, not counting built-in agents, add up to more than an estimated 15,000 tokens. Aiko can lower that total in two ways:

* Shorten the `description` frontmatter in the agent files, either by hand or by asking Claude to trim the descriptions for her.
* Remove the agent files she no longer uses, such as those left over from old clients.

Until she does, Claude Code continues to load every agent.